Shell history is how a solo developer re-runs test requests for her birdwatching field-notes app: press the up arrow, press Enter. The saved `curl` line holds a literal access token for the Claude API, so she edits the line by hand whenever that token expires.

Command substitution removes the edit. In a shell, `$(...)` runs a command and inserts its output, so the header can ask `ant`, the Claude Platform command-line tool, for the token each time the request is made:

```bash
-H "Authorization: Bearer $(ant auth print-credentials --access-token)"
```

On every run, `ant auth print-credentials --access-token` prints the active profile's access token, refreshing it first if it is expired or near expiry. The history entry now stores the command in place of a token. This approach relies on an `ant auth login` session, and CI jobs use Workload Identity Federation instead.